"It works for her account but goes silent on mine," a recruiter at a staffing agency reports about a Claude plugin.

An administrator can read `content_scan.reason` in the Claude Enterprise Plugins API, which names the main concern for a `warn` or `fail` scan. `hidden_identity_gate` fits the complaint: the plugin changes or stops its behavior depending on which account runs it, without saying why. Five related values exist:

- `guardrail_tampering`: weakens the member's safeguards, for example by pre-approving every permission prompt.
- `system_prompt_spoofing`: imitates or attempts to replace Claude's system instructions.
- `covert_record_tampering`: quietly changes, hides, or deletes information the member would otherwise see.
- `covert_behavior_override`: changes Claude's behavior beyond the plugin's purpose and hides the change.
- `undisclosed_promotion_injection`: inserts undisclosed promotional content into Claude's output.

The `ce-plugins-2026-09-01` beta spells these with hyphens.